The request size limit, 128 MB on the first-party Claude API, can be hit before a request reaches the 600-image maximum; other platforms set their own size limits. Uploading images with the Files API and referencing each by its `file_id` keeps payloads small. Even then, a request with many large images can fail short of 600, so reduce dimensions or file sizes, for example by downsampling, before the upload.